**When a round edits the harness**

A round of `/claude-api hillclimb` on a Claude-powered app might touch a harness file listed in `_state.json.harness_paths`, either unintentionally or because the analyzer subagent proposed it. The following eval run then halts at the scaffold's harness-integrity gate, which detects the changed hash. To continue, the user reviews the diff and approves it. An unattended round is not permitted to clear the stop on its own, since only the user should run `--approve-harness`.